Registering an Entra ID application is not the last Azure step for in-app sign-in to Claude Desktop on 3P (third-party) with Microsoft Foundry. The users or groups who will sign in also need permission to run inference, and that permission comes from a role granted on the Microsoft Foundry resource. One role that permits inference is **Cognitive Services User**.